The data-source skill in the Zebra BI plugin for Claude resolves a dataset once and remembers it. The dataset can be a local CSV or Excel file, an Excel file in SharePoint/OneDrive, or a Power BI semantic model reached through a Power BI/Fabric MCP. The skill also profiles the dataset, covering properties such as its encoding and date order.